**`claudeAiImport` after returning to a managed profile**

`claudeAiImport`, set in a Claude Desktop managed profile with `enabled` set to `true`, lets users import conversations that they created under the Enterprise Admin Console's configuration. It is useful after a device returns to a managed profile, meaning a macOS configuration profile, a Windows registry policy, or `/etc/claude-desktop/managed-settings.json` on Linux. At that point the console-era conversations remain on the device but are absent from the app's history under the profile.